**Q: I came across a file called gotchas.md in a tax skill for Claude. What is it, and does it count as tax advice?**

That file is a reference document for the tax-season-organizer skill, which belongs to Anthropic's small-business plugin in the GitHub repository anthropics/knowledge-work-plugins. Titled "Good / Bad Patterns", it sets out common failure modes in tax estimates and 1099 preparation, pairing each bad approach with a good one.

It is not tax advice. The plugin's README states that the plugin assists with small business workflows but does not provide financial, tax, legal or HR advice. It adds that the business owner, and where appropriate a qualified professional, should review all outputs before use.